**Directory (Claude Cowork plugins)**

The Directory, reached through Customize → Plugins in Claude Cowork, is the place to check before building a plugin. An organization's admin may have already published plugins for that organization. A plugin is a packaged set of skills built around a job, and Cowork users can also build their own, but looking in the Directory comes first.